**Q: My code has always treated the first content block as the tool call. With claude-haiku-5-5 the first block is sometimes something else. Bug?**

It isn't a bug. Claude Haiku 5.5 (`claude-haiku-5-5`) may return a thinking block before the `text` or `tool_use` block in a Messages API response. The Claude Cookbook "Tool choice" notebook shows this in two `tool_choice={"type": "auto"}` examples: one response held a `ThinkingBlock` followed by a `TextBlock`, and another held a `ThinkingBlock` followed by a `ToolUseBlock`. Read content blocks by type rather than by position. In the Anthropic Python SDK, loop over `response.content` and check each block's `type`:

```python
for block in response.content:
    if block.type == "text":
        print(block.text)
    elif block.type == "tool_use":
        print(block)
```

This loop passes over blocks of type `'thinking'` and works whether or not one is present.